**`enrolled` versus `in_progress` versus `withdrawn`**

`enrolled`, as the `status.type` of a Claude Academy enrollment in the Admin API, describes a member who enrolled but hasn't started a lesson or taken a quiz on Claude Academy. `in_progress` applies once they have started a lesson or taken a quiz; either one is enough. `withdrawn` means that they withdrew from the course. The remaining value is `completed`. Anthropic can add statuses, so code should handle any value it doesn't recognize as not completed.